A test run for a travel-itinerary planner built on Claude sat at 49 of 50 cases overnight. The script was supposed to give up after a period of silence, yet that timer never fired on the last streaming response.

A hung streaming connection can emit keepalives indefinitely. Those keepalives look like activity, so they defeat any inactivity-based timer. An eval runner for a Claude app therefore needs a hard per-case wall-clock ceiling: a limit on the total time a case may take, independent of whether the stream seems alive. Only that kind of limit reliably reclaims the slot that the stuck case is holding.

When the ceiling fires, the runner fails the case and records it as a timeout. It does not record a zero, since a zero would look the same as a bad itinerary in the score column.